"Just tick one more permission on the key we have," suggests the team lead at a brewery group, where a developer is building a weekly report of staff progress in Claude Academy courses.

That isn't possible. The Admin API's enrollments endpoint (for Claude Enterprise organizations without HIPAA readiness enabled) needs an Enterprise Admin API key with the `read:academy` scope, and the scope can't be added to an existing key. The organization's primary owner has to create a new key with it in claude.ai.

Two properties of the new key shape the setup. It reads only the organization that it was created in, so it must be created in the organization whose members the report covers. And anyone holding it can read members' email addresses and course records, so it goes into a secrets manager. The report job can receive it through the `ANTHROPIC_API_KEY` environment variable.